`/workforce-management/organizational-groups` is the Zoom Workforce Management API path for working with organizational groups without naming a specific one. It accepts two methods, as listed in the Zoom plugin's endpoint reference in Anthropic's `knowledge-work-plugins` repository. GET returns multiple organizational groups, under the operation ID `getMultipleOrganizationalGroups`. POST creates an organizational group, under the operation ID `createOrganizationalGroup`.

```
GET /workforce-management/organizational-groups
POST /workforce-management/organizational-groups
```